Code that parses a plugin listing from the Plugins API for Claude Enterprise organizations finds each kind of detail in a named field. Identity and labels are in `type` (`"plugin"`), `id` (`plugin_...`), `name`, `display_name` and `description`. Ownership and origin come from `owner`, `marketplace_id` and `created_by`. For versions, read `served_version_id`, `served_version_pinned`, `latest_version_id` and `manifest_version`. The organization's installation preference appears in `organization_installation_preference` and `organization_installation_preference_inherited`. Each object also has `content_scan`, `components`, `reach` and the timestamps `created_at` and `updated_at`. The objects sit in the response's `data` array, next to a `page_...` cursor named `next_page`.